`messages.create()` accepts `cache_control` as a top-level argument, in addition to the per-block form. Passed this way, it lets the Claude API choose the prompt-cache breakpoint, the point where the cached prefix ends, and the API puts it on the last cacheable block. It is the simplest choice whenever fine-grained placement isn't needed.

```json
"cache_control": {"type": "ephemeral"}  // at the top level of the request
```